"I'm not a lawyer, so is this even meant for me?" A finance analyst asks the question after a colleague mentions that the company's contracts could be reached from Claude. He handles contract data when he prepares figures, but he has never drafted an agreement.

Juro's MCP server, offered through the Juro contracts listing in the Claude marketplace, is intended for him. The listing names its audience as "any business user who needs to work with contracts or their data." That wording sets no job title as a condition, and it covers two needs: working with the contracts themselves, and working with the data in them. The analyst falls under the second. Once the server is connected through the listing's "Add to Claude" button, he can access contract intelligence directly from Claude.